**Q: What uptime does Anthropic promise for MCP tunnels, and where do I sign up?**

None is promised. MCP tunnels on Claude Platform, which connect a workspace to your private Model Context Protocol (MCP) servers, are a research preview on the Claude API. They come "as-is", without any commitment on uptime, support or continuity, and Anthropic may change or discontinue them at any time. There is also a dependency outside Anthropic: the underlying transport comes from a third-party network provider, Cloudflare, which makes no availability commitment for it. To get access, fill in the request form at https://claude.com/form/mcp-tunnels.